**Q: I tried importing the Claude client with curly braces out of habit, then second-guessed myself. What's the standard import in TypeScript?**

The `Anthropic` client class, which you use to call the Claude API from TypeScript, is the default export of the npm package `@anthropic-ai/sdk`. The standard line is therefore a default import, written without braces. Add the package to your project first:

```bash
npm install @anthropic-ai/sdk
```

Then import the class and create a client:

```typescript
import Anthropic from "@anthropic-ai/sdk";

const client = new Anthropic();
```

Calling the constructor with no arguments picks up credentials from `ANTHROPIC_API_KEY`, `ANTHROPIC_AUTH_TOKEN` or an `ant auth login` profile.